**`tool_input` and `tool_parameters`**

`tool_input` and `tool_parameters` are fields in Claude Cowork's OpenTelemetry events (Team and Enterprise plans) that hold file paths, command arguments, and other tool inputs. That data is exported when content capture, set with the `otlpContentCapture` device policy, includes tool details. Tool parameters may include sensitive values, so an organization should plan its retention and access policies with these two fields in mind.